**Where session-wide instructions belong**

Some instructions are meant to apply to every session rather than to be written into every prompt. Instructions of that kind should be moved out of individual prompts and into a steering method, with CLAUDE.md files and skills given as the named options. The recommendation is Anthropic's, from the closing advice of "Best practices for prompt engineering for 2026," dated November 10, 2025.